**Q: Our agent has a long cached conversation. When Claude refuses a turn and we switch models, we pay to cache that history a second time. Is there anything built in for this?**

Yes, it is called fallback credit, a beta feature of Claude Platform. It lets you retry a refused request on another model, the fallback model, without paying to cache the conversation twice. The refusal comes with a credit token, and your retry redeems it. The tokens that the refused request read from its cache are then billed at the fallback model's cache read price rather than its write price. Two conditions matter: the original request must have carried the beta header `fallback-credit-2026-07-01`, or the refusal has no token, and the token expires after 5 minutes.